**I assumed `stop_hook_active` just means "a stop hook is running right now", so it would always be True in my SubagentStop callback. Also, can I see what the subagent said last?**

The flag means something narrower. In the Python Agent SDK's `SubagentStopHookInput`, the input passed to `SubagentStop` hooks, the boolean `stop_hook_active` is `True` when the subagent is already continuing because of a stop hook.

For the final text, read `last_assistant_message`, a string with the text of the subagent's last message. That field is optional, so use `.get()` instead of indexing it:

```python
from typing import Any
from claude_agent_sdk import HookContext


async def inspect_stop(
    input_data: dict[str, Any], tool_use_id: str | None, context: HookContext
) -> dict[str, Any]:
    if input_data["stop_hook_active"]:
        print("Subagent is already continuing because of a stop hook")
    print(input_data.get("last_assistant_message"))
    return {}
```